The **List price** column of the **Spend by channel** table, found at `claude.ai/analytics/claude-tag`, shows each Slack channel's Claude Tag spend at list price for the current month. Its figures include usage that a promotional credit covered. That sets it apart from the breakdown on the Claude Tag usage page (`claude.ai/admin-settings/usage/claude-tag`), where credit-covered usage isn't counted and shows as $0.00. The analytics page refreshes once a day, so today's work appears in the column tomorrow.